Morningstar Credit Analytics, a connector that can be added to Claude, includes three explorer tools and four portfolio tools. The explorer tools are `explorer_filters_get`, `explorer_filter_options_get` and `explorer_search`. The portfolio tools are `Portfolios`, `PortfolioIntelligenceData`, `PortfolioIntelligenceUi` and `Morningstar-portfolio-analysis-tool`. Together these seven close out the tool list on its Claude marketplace page.